After running fixes a second time, a QA engineer sees that yesterday's patch for one finding has disappeared, while a notes file she saved in the same folder is still there. Both results are intended in the Claude Security plugin for Claude Code.

On every run, the script `patch_artifacts.py` removes any `F<n>.patch` or `F<n>.md` that an earlier run left in the `patches/` folder and that it did not write this time. This keeps the folder matching its index, `PATCHES.md`. A finding that earned a patch before and is declined now never keeps a stale, unlisted patch. Other files in the folder are never touched, which is why her own notes survived. The index tells her why the finding now has no patch.